**Which writes can cross a symlink in Claude Code**

Writes reach a file through a symlink in Claude Code when a shell command in Bash or PowerShell performs them, or when the link is a directory somewhere along the path to the file. The case that gets turned away is a request whose path is the symlink itself. There the write is refused and Claude is pointed to the link's target, a check made by Claude Code's Edit and Write tools.